A doctoral student comparing how judges in several countries treat the same issue has collected citations from Italian, French and British courts, along with a few from the EU level. He wonders which of them his assistant's research plugin could look up.

Aptus.AI - NextOS, listed in the Claude marketplace, can find what a court ruling holds from its citation, and its listing states that case law covers Italy and the Court of Justice of the EU. His Italian judgments and those of the Court of Justice are within that scope. The French and British rulings are outside the stated case law coverage: France and the UK appear in the listing among the jurisdictions for legislation and regulatory sources, which is a separate category from court decisions.